**Is the Claude Agent SDK just another API wrapper, or does it actually do what Claude Code does?**

It is much more than a wrapper around API calls. The Claude Agent SDK packages Claude Code as a library so that you can build production AI agents on it. What you get is the machinery Claude Code itself runs on: its tools, its agent loop, and its context management. You program all of that from your own code, in either Python or TypeScript. So if you like how Claude Code works through a task and want that behavior inside an application you are shipping, the Agent SDK hands you those same components in programmable form, and you do not have to rebuild them on top of raw API requests.